**Q: What does a minimal Flask route for receiving Managed Agents webhooks look like, status codes included?**

Verify first, inside a try block, using the Python SDK's `client.beta.webhooks.unwrap()` on the raw body and the headers:

```python
import anthropic
from flask import Flask, request

client = anthropic.Anthropic()
app = Flask(__name__)


@app.route("/webhook", methods=["POST"])
def webhook():
    try:
        event = client.beta.webhooks.unwrap(
            request.get_data(as_text=True),
            headers=dict(request.headers),
        )
    except Exception:
        return "invalid signature", 400

    # dedupe on event.id, then handle event.data here
    return "", 204
```

When verification raises an exception, the route returns `"invalid signature", 400` and processes nothing. After handling a valid event, it returns an empty 204; any 2xx status acknowledges a delivery. The client reads the endpoint's `whsec_` signing secret from the `ANTHROPIC_WEBHOOK_SIGNING_KEY` environment variable.